An online furniture store uses the Claude API in two places: a support chat with a scored test set, and a nightly job writing product descriptions that has no tests. The developer wants to cut costs on the nightly job and figures a passing chat eval will prove nothing broke.

It won't. A cost change on a path that no eval covers cannot be validated by the eval that exists, because those tests never exercise that path.

What she can do depends on the kind of change. A free win, meaning one that lowers spend without lowering output quality, such as prompt caching or batch processing, can be applied to the nightly job and measured on cost only; she labels the result that way. A tradeoff, such as lower effort or a cheaper model, exchanges intelligence for cost, so it stays an unapplied proposal while the description path has no eval.